A food truck owner is putting together figures for a lender. His ad platform and his customer records disagree about how many sales the ads produced, and he asks whether Claude could just split the difference and give him one tidy number.

The ad-manager skill in Anthropic's Small Business plugin rules that out: "Never publish one blended figure." Its stated reason is that owners forward these numbers to partners and lenders, which is exactly what he plans to do.

Instead, the skill has Claude show the platform figures and the figures from the CRM, the system that tracks leads and deals, side by side, each labeled by who reported it. The number to steer by is cost per closed job from the CRM, and the platform figure is marked as the optimistic bound.